**Sending a live app's change to review resets Who can link**

**Who can link** is the setting that shows who may connect an organization to a Linked billing app (Claude Platform OAuth, beta). Sending a live app's change to review switches it back to **Test users only**. The Claude Console brings back the **Test users** list with its earlier members, and the developer may add or remove people. When Anthropic approves the change, the app is live again, any eligible customer can link, the list is hidden, and the testing cap rules stop. With invoiced billing, no change starts a review.